**The federation issuer's maximum token lifetime**

The maximum token lifetime of a federation issuer caps how long an identity token presented to Anthropic may be valid. It defaults to 1 hour. Anthropic's token-exchange endpoint, used in Workload Identity Federation for the Claude API, rejects any identity token whose lifetime is longer than the issuer's configured maximum. Every SPIFFE implementation is subject to the check, not SPIRE alone. SPIRE users should hold `default_jwt_svid_ttl`, the default lifetime of JWT-SVIDs (signed workload JWTs), at or under the maximum, and do the same for any override set on a registration entry.